**Showing the label and version number of what members receive**

To display the name, summary and version number of the Plugin version that claude.ai currently serves to a Claude Enterprise organization's members, read three fields from the Plugins API's Plugin object. The display name is `display_name`, the summary is `description`, and the manifest's `version`, normalized for display, is `manifest_version`. They follow the served version, which is not always the newest one, and any of them may be null. Organizations on Claude Console, or with HIPAA readiness enabled, cannot call this API.